**Customer bucket and Anthropic organization: when the tie forms**

A customer's bucket for Enterprise Frontier Safeguards (EFS) on Claude Platform, whether Amazon S3 or Google Cloud Storage, becomes tied to the platform's Anthropic organization the first time it is attached successfully. The customer creates and holds the bucket, yet the organization it is bound to is the platform's. During the beta, the platform talks to its Anthropic account team before attaching a customer's bucket.